`key_hash` is the value that matches a key to its signature line on an Access Transparency log checkpoint (beta, Compliance API). Look for the line named for your origin whose first 4 decoded bytes equal the key's `key_hash`, then verify the remaining bytes with that key's `public_key`. A newly fetched checkpoint must pass this for every required key, meaning those Anthropic publishes as signing on the fetch date, after exclusions. For a checkpoint saved earlier, one valid signature from a key that was signing at save time is sufficient.